**Decision guide: which Claude Code hook fits the job?**

An instruction written in a CLAUDE.md file is a request that Claude usually follows. A hook is deterministic code attached to an event in Claude Code's loop, and it turns that kind of rule into one that is always followed. Writing a hook costs some effort at the start. The return comes when it catches a problem during a run that nobody is watching.

Auto-formatting after an edit, usually done on PostToolUse, is only one use. Choose the event by what you need to control.

**A tool call must be guarded: use PreToolUse.** It fires before the call, and it offers two responses to a risky command.

- *Block* when the command should not run at all. Return `permissionDecision: "deny"` and the call is refused.
- *Redact* when the command is acceptable apart from one piece. Return `updatedInput` with a rewritten call, for instance one in which an `sk_live_` key has become `REDACTED`. The command then runs without the secret. Pair the rewrite with `ask` to approve it yourself, since `allow` runs it with no prompt.

**The turn must not end early: use Stop.** It fires when Claude wants to finish its turn, and the hook can refuse if a condition is unmet. Exit code 2 blocks Stop, while exit code 1 does not block.

**Working state must survive compaction: use SessionStart with the `compact` matcher.** Print a brief summary of the files being worked on, and Claude continues from that point rather than starting cold. Do not pick PostCompact for this purpose.